**A `plugin.json` manifest with `"required"`**

`.claude-plugin/plugin.json` is the manifest of a plugin in `org-plugins/`, the system-wide directory that Claude Desktop on 3P loads organization plugins from. The manifest below names the plugin, gives its version and description, and makes it mandatory through its last field. With `installationPreference` set to `"required"`, the plugin installs automatically and users don't see **Uninstall**.

```json
{
  "name": "code-reviewer",
  "version": "1.0.0",
  "description": "Internal code review assistant",
  "installationPreference": "required"
}
```